The central IT team of a hotel group oversees a parent organization with a linked organization for each regional brand. To see which plugin releases each brand has, an administrator has been emailing every regional office for a separate key.

One key can do this through the `organization_id` query parameter of List Plugin Versions (`GET /v1/organizations/plugins/{plugin_id}/versions`) in the Claude Plugins API. The key needs the `read:org_audit` or `read:compliance_org_data` scope and must have been created for all of the parent organization's linked organizations. It can then name a child organization of that parent in `organization_id`, by UUID or by `org_`-prefixed ID, and read that child instead of the organization the key was created in. The `read:compliance_org_data` scope works only while the Compliance API is enabled.

The Plugins API serves only Claude Enterprise organizations, never Claude Platform (Claude Console) organizations or those with HIPAA readiness enabled.